Yuki is adding her first hook to a Claude Code plugin for her design studio's website project. She knows there are helper scripts but not which order to use them in.

The README for the hook-development utility scripts in the plugin-dev toolkit (anthropics/claude-plugins-official) lays out a typical workflow of seven steps. She writes the hook script, lints it, creates test input and edits it as needed, then tests the hook. After that she adds it to `my-plugin/hooks/hooks.json`, validates that configuration, and finally tries it in Claude Code itself.

```bash
vim my-plugin/scripts/my-hook.sh
./hook-linter.sh my-plugin/scripts/my-hook.sh
./test-hook.sh --create-sample PreToolUse > test-input.json
./test-hook.sh -v my-plugin/scripts/my-hook.sh test-input.json
# Edit my-plugin/hooks/hooks.json
./validate-hook-schema.sh my-plugin/hooks/hooks.json
claude --debug
```

In this order the script is linted and tested alone before it is ever listed in `hooks.json`.